An IT administrator at a logistics firm has been asked to approve an AI add-on for the people team. He looks at its preset connections and worries that the company will have to switch to those exact products.

The company can keep its tools, as long as they have MCP (Model Context Protocol) servers. Plugins in Anthropic's knowledge-work-plugins repository, the HR plugin among them, are tool-agnostic. They describe workflows in terms of categories such as HRIS (human resources information system), ATS (applicant tracking system) and email, rather than specific products.

The presets he saw come from the `.mcp.json` file, which pre-configures specific MCP servers. Those servers are not the only ones allowed, because any MCP server in the same category works. His review therefore comes down to checking, category by category, whether the firm's existing tool has an MCP server.